**Late results beside a programmatic call's answer**

A late result is the second `tool_result` for an async call on the Claude Messages API, sent when the slow work has an outcome. It may share a `user` message with the final result of a programmatic tool call, meaning a call whose `caller` names code execution. In this JSON message, `toolu_05` came from Claude's code and `toolu_01` is an earlier async call:

```json
{
  "role": "user",
  "content": [
    { "type": "tool_result", "tool_use_id": "toolu_05", "content": "42 rows matched" },
    { "type": "tool_result", "tool_use_id": "toolu_01", "content": "Build succeeded" }
  ]
}
```